# Pre-rollout checklist: device-code sign-in for Claude Desktop on 3P with Microsoft Foundry

The device-code flow, the default for in-app Entra ID sign-in, shows users a code to enter at microsoft.com/devicelogin. Before inviting users, open the app registration under **App registrations** in the Microsoft Entra admin center and work through these checks.

## App registration

- [ ] **The Azure Cognitive Services permission is granted and consented.** This is the item to confirm whenever sign-in fails at the token step.
- [ ] **Allow public client flows is enabled.** The device-code flow requires it, so check it too after a token-step failure.
- [ ] **`user_impersonation` is listed under API permissions.** If it is absent, sign-in returns `AADSTS650057`, and adding the permission there resolves it.
- [ ] **Someone has consented to `user_impersonation`.** Without consent from either an administrator or the user, the error is `AADSTS65001`. Select **Grant admin consent** on the **API permissions** page. In a tenant that allows user consent, users can accept the consent prompt themselves.

## What to tell users

- [ ] **They have five minutes per attempt.** The broker flow has the same limit, and the browser flow allows ten minutes. A user who misses the limit sees the attempt fail and can click **Sign in with Microsoft** to retry.
- [ ] **A later Sign in again prompt is expected behavior.** Claude Desktop shows it when the credential can't be renewed silently, which in the device-code flow means that the stored refresh token expired or was revoked. Clicking the prompt reopens the configured sign-in flow.